An engineering lead, Daniel, asked Claude to assess his team's billing module before a planned rewrite. The assessment read well, and he was tempted to paste it into the planning ticket as the final decision.

Daniel had added the module to a Claude project with the GitHub integration, which lets Claude read a repository's code. The recommended way to use the result is to combine it with human expertise and treat Claude's analysis as a starting point for team discussion.

He puts the analysis on the agenda for the design meeting instead and asks the engineers who maintain billing to respond to it. They have background that Claude lacked: the integration retrieves file names, file contents, and branch content, but not commit history, pull requests, issues, or repository metadata. Debates recorded in old pull requests were not part of what Claude read.